A developer is building an internal search box where colleagues type a tool's name to see how much it is used through Claude. People type "GitHub MCP", "GITHUB" or "github", and he is about to write cleanup code for each variant.

The `connector_name` filter on the Claude API's beta Get Connector Usage endpoint already tolerates these inputs. It matches case-insensitively, and a display name such as 'GitHub MCP' also matches its normalized stored form, 'github':

```
GET /v1/organizations/analytics/connectors?date=2026-06-08&filter[]=connector_name:GITHUB
```

Some rows hold an opaque connector id in `connector_name` instead of a readable name. For those rows, the filter also matches the connector's display name, `connector_display_name`. Display names are not unique, so his page should allow for several results. The endpoint requires a Claude Enterprise plan and a key with the `read:analytics` scope.